**Glossary: files in a Claude eval variant directory**

These terms describe the files that the claude-api skill's report builder reads for an eval of a Claude-powered application. A *variant* is one version of the app under test, stored in its own directory as `baseline` or `v<N>`.

**`results.jsonl`.** The score file, with one JSON object per case carrying scores, perf figures and tags. It is required for every variant, and `baseline` is no exception. A variant that lacks it has no data in the report.

**Trace.** The transcript of one case, saved as `traces/<id>_rep<k>.json`. Every variant needs traces. They are what a reader clicks through to from a case, so without them nobody can audit how the app behaved.

**`tool_result` turn.** The entry in a trace that records what a tool returned. It is a separate turn placed after the tool call, and the output sits in `content` as a string, even when that output is itself JSON:

```json
{"role": "tool_result", "content": "{\"price\": 187.42}"}
```

**Snapshot pair.** Two copies of one edited file, both placed in a non-baseline variant's directory. The copy taken before the edit is named `<name>.before.<ext>`, and the edited copy is named `<name>.<ext>`. Each edited file gets its own pair.

**`summary.json`.** An optional metadata file with four keys: `description`, `label`, `target` and `suspicious`. The value of `target` is `"system_prompt"`, `"skill"`, `"tools"` or `"code"`. A variant without this file still gets described, because the report builder falls back to the first line of `change.md`, the note that explains what changed in the variant.